**Q: Claude Science: hosted website or something I install? Which operating systems?**

You install it. Anthropic's Claude Science is a standalone application for macOS and Linux. It runs a local daemon, which is a background process on the machine where it is installed, and its user interface opens in the browser.

Anthropic compares this arrangement to a Jupyter notebook. The model is the same, a local process paired with a browser UI, with one difference: in Claude Science the agent is driving. Although you interact through a browser window, the application behind that window is running on the macOS or Linux machine where you set it up.